**Q: If my guard hook crashes, the Agent SDK blocks the tool call automatically, right?**

No. On most events, the action goes ahead when a Claude Agent SDK callback throws or returns invalid output, so a crashed `PreToolUse` guard lets the call reach the normal permission flow. The matcher's `onFailure` option (`on_failure` in Python) sets what a failed callback does. It accepts `"continue"` or `"block"` and defaults to `undefined`; `"block"` blocks the action.

```python
HookMatcher(matcher="Bash", hooks=[check_policy], on_failure="block")
```

Here `check_policy` is your own callback. Blocking requires TypeScript Agent SDK v0.3.317 or later, or Python Agent SDK v0.2.177 or later. Some events don't always block: `Stop`, `SubagentStop`, `TaskCompleted` and `TeammateIdle` ignore the option. A callback that returns nothing counts as failing, so return `{}` when it has no opinion.